The `http://` scheme is refused at startup in two settings of self-hosted Claude Managed Agents 0.20.0 when a deployment comes from 0.17.0 or earlier. For an `issuer_url`, follow the steps for moving an issuer to HTTPS. For a secret manager address, switch to `https://`, and remember that the address can also appear in variables such as `AWS_ENDPOINT_URL`. The new release doesn't start while either one still begins with `http://`.